People who want Claude to work with document approval workflows in wflow.com can add a marketplace plugin built for that purpose. It provides agent skills for those workflows and connects to `mcp.wflow.com`. The listing states that the wflow MCP server is required, so the skills depend on that server. In the Claude marketplace, this plugin goes by the name Wflow.